**Q: My understanding is that an on-demand compaction request on the Claude API doesn't have to run in the foreground. True?**

True. Anthropic's September 14, 2026 announcement of on-demand compaction says, "The request can run in the background." The request in question is the one where your application sends the top-level `compaction` parameter and the Claude API returns a signed compaction block summarizing the messages you sent.

Once you have that block, send it first on later requests, in place of the messages it summarizes. On-demand compaction lets the application pick the moment for summarizing instead of waiting for a limit, and it is in beta on select models on the Claude API with the `compact-2026-09-04` header.